A construction site supervisor, Luis, would like Claude to reach his calendar and team chat. He does not know where to set that up, and he wants to sign off on some steps himself before anything happens.

Both concerns were on the agenda of "Connectors: put Claude to work in the tools you use every day," a webinar that Anthropic and its partner Andela scheduled for December 18, 2026. A connector brings context into Claude from tools such as email, calendar, files and chat, and lets Claude take action. Under the heading "How to add a connector," the session was set to teach three things: where to find connectors in Claude, how to add one, and how to choose what Claude can do on its own and what needs the user's approval. The third item is the one that speaks to Luis's wish to sign off first.